**Finding shared setup for a Browser Use Demo test**

A test of the Browser Use Demo, in Anthropic's claude-quickstarts repository, that needs environment variables set uses `mock_environment`, while one that needs them removed uses `clean_environment`. Test data comes from `sample_messages`, `edge_case_messages` and `sample_tool_result`. Stand-ins for Streamlit, `BrowserTool` and the event loop come from `mock_streamlit`, `mock_browser_tool` and `mock_asyncio_loop`. These eight pytest fixtures, which are shared pieces of test setup, are defined in the suite's `conftest.py`.